MyBills AI, a Claude marketplace plugin for checking household bills in India, keeps two kinds of record for its user. Bills that the user checks are saved for next time. Separately, every bill that the user has paid stays in their history, recorded with its amount, its date and its time. The payments themselves are made on recip.to and not inside Claude.